Claude Code's diff panel, the `/diff` view beside the conversation in fullscreen rendering (v2.1.287 or later), holds still during an unfinished merge, rebase, cherry-pick or revert. It keeps showing the changes it last read from git, so it doesn't fill with the operation's incoming changes. The panel updates at its first refresh after the operation ends, for example when Claude next edits a file.